Two colleagues at a design agency each had a plugin customized in Cowork. One saw a short checklist about a single skill, and the other saw a list grouped by theme. They want to know why the lists differed.

Phase 2 of the cowork-plugin-customizer skill, from Anthropic's knowledge-work-plugins repository, builds a todo list of changes scoped to the customization mode. In scoped customization, the list includes only items related to the section the user asked about. In general customization, Claude reads the plugin files, understands the current config, and identifies what needs to change based on the user's request. In generic plugin setup, Claude finds all `~~`-prefixed template placeholders and groups them by theme, using:

```
grep -rn '~~\w' /path/to/plugin --include='*.md' --include='*.json'
```

The single-skill checklist fits scoped customization, and the themed list fits generic setup.